Teams that keep their information in Salesforce may want it available while they talk with Claude. The Claude Marketplace features an offering for that purpose, which carries both data and intelligence from Salesforce into Claude conversations. Its name is Salesforce in Claude, and it appears in the marketplace alongside plugins such as Slack, Notion and Microsoft 365.